An editor that offers two import choices for one class name is a normal sight when writing Message Batch code with the Claude Java SDK. Message Batches run Messages API requests asynchronously, and their params classes, `BatchCreateParams` and `BatchResultsParams`, keep unprefixed names on the beta path. Pick by client path: calls on `client.messages().batches()` take the standard package, while calls on `client.beta().messages().batches()` take `com.anthropic.models.beta.messages.batches`.

```java
// standard path
import com.anthropic.models.messages.batches.BatchCreateParams;

// beta path (use this line in place of the one above)
import com.anthropic.models.beta.messages.batches.BatchCreateParams;
```